**Q: How does Pressmaster come up with topics for a user to write about?**

Ideas come from what Pressmaster CEO Raoul Plickat calls the "ideation ecosystem," which is driven by Claude. It is a background layer that combines three signals: audience intelligence, real-time trends and each user's accumulated knowledge. Whenever a user interacts with the Pressmaster platform, an agent is triggered to reason across those signals. The agent then surfaces content ideas aligned with where that specific person would naturally take the conversation. Pressmaster is a startup that produces thought leadership content for founders and executives, and this layer is described in Anthropic's case study on the company.